**Runbook: moving an organization's Claude custom connector to your own OAuth client**

Use this on a Team or Enterprise plan when the documentation of a remote MCP (Model Context Protocol) server says it requires an OAuth client that you register yourself, and the existing custom connector was added with a different setting.

**Who runs it.** Owners and Primary Owners, and on Enterprise plans also people with a custom role that includes Manage access to Libraries.

1. **Register the client.** Set `https://claude.ai/api/mcp/auth_callback` as its redirect URL. Note the client ID, and the client secret if the server issues one.
2. **Remove the old connector.** Changing a custom connector requires removing it and re-adding it with the new details. In Organization settings > Connectors, open the three-dot menu on its row, select the option that removes it for everyone, such as "Remove from your organization" or "Remove from your team," and follow the prompts.
3. **Add it again.** Click "Add," hover over "Custom," select "Web," enter the server URL, and click "Continue." With "OAuth" as the Sign-in method, choose "Your own OAuth client," enter the client ID and any client secret, and click "Add."
4. **Handle a duplicate message.** "Your organization already has a connector with this URL" or "You already have a connector with this URL" means the URL is already added. Check your own connectors, or have an Owner check Organization settings > Connectors.
5. **Tell members.** Each member opens the connectors page, finds the connector, usually marked "Custom," and clicks "Connect" to authenticate.